"Ready to share with noted caveat" is the confidence verdict that closes an illustrative example of Claude checking a shared analysis document. The caveat concerns a denominator that excludes trial users, which Claude flags because it could overstate the conversion rate by ~5pp. Earlier in the example, Claude reviews methodology, looks for survivorship bias in a churn analysis and verifies aggregation logic. The README of Anthropic's Data Analyst plugin, in anthropics/knowledge-work-plugins, uses this example to show the `/validate` command.